Chariot's plugin for Claude, which nonprofits use to manage donations and deposits, relies on OAuth for access to the connected Chariot account. Its marketplace listing describes this as "secure OAuth access scoped to exactly the data and actions you authorize". By that description, the user's authorization sets both which data and which actions the access covers.